**What skills will I come away with from AI Fluency for Scientists?**

*Before I suggest this Claude Academy course at our group meeting, I'd like to tell people what they will actually be able to do afterward. What does it teach in practical terms?*

AI Fluency for Scientists (beta) lists three abilities that you should have by the end. The first is getting help with the analysis of sensitive data without sharing the data itself. The second is requesting answers that you can verify, where the code, the assumptions and the sources are all shown. The third is handing off an entire workflow and then testing whether the result deserves your trust. The course is aimed at working life scientists and needs no AI experience.